A team that preferred to run its agent's tool execution somewhere other than Anthropic's infrastructure got that choice in Claude Managed Agents on May 19, 2026. Customers on Claude Platform on AWS received the same choice later in the month, on May 29, 2026. The feature that provided this alternative location for tool execution is the self-hosted sandbox.